**Q: My hunch is that most companies don't have their systems ready when an agent project kicks off. Does Anthropic have numbers that back this up?**

Anthropic's own field numbers support your hunch. According to its December 14, 2026 article "Don't let infrastructure slow down your agent build," Anthropic asked 15 of its forward deployed engineers about their recent deployments, and 14 said the infrastructure the agent needed wasn't in place when work began.

Two projects show how long the wait can be. On one, data access took about five months. On another, production MCP servers, the servers through which an agent reaches a company's systems, took about two months.